**Q: I assumed the 20-minute model call limit was the only clock on a reply in self-hosted Claude Managed Agents. Our gateway collects the full response before forwarding it, usually in under ten minutes. Are we safe?**

Not if your replies stream. A second limit applies: `limits.stream_idle_timeout`, which defaults to 5 minutes. The 20-minute figure is the default of a different setting, `limits.model_call_timeout`.

When a model gateway buffers a streamed reply, meaning that it holds the output instead of passing it along as it arrives, and the hold lasts longer than `limits.stream_idle_timeout`, the server retries until the turn fails. Each of those attempts might be billed, so you could pay several times for a turn that never completes. Turn off buffering in the gateway. If that isn't possible, turn off streaming on the server.